**Q: I've been following an MCP working group that shipped everything it planned. I assumed these were standing committees. Does it just keep meeting?**

Working groups in the Model Context Protocol (MCP) project are not permanent. A working group lasts until its deliverables are complete, and it is retired once it has completed all planned deliverables. Inactivity leads to the same result: a working group that has had no active work for a sustained period is retired as well. Both cases are in addition to retirement by proposal, where the Lead or a Core Maintainer proposes it with rationale and a Core Maintainer or Lead Maintainer approves. The ongoing kind of group is the interest group, which continues while its topic is relevant.